**`claude plugin marketplace add`: GitHub shorthand and local paths**

`claude plugin marketplace add` turns its argument into a marketplace source, the object that tells Claude Code where to fetch `marketplace.json`. The forms `owner/repo`, `owner/repo@ref`, and `owner/repo#ref` produce a `github` source. A path to a `.json` file produces a `file` source, and a path to a directory produces a `directory` source. Both local types have a single field, `path`.

```bash
claude plugin marketplace add owner/repo@main
claude plugin marketplace add ./my-marketplace/.claude-plugin/marketplace.json
claude plugin marketplace add ./my-marketplace
```